**Full access as a remedy for repeated guest-check failures in Claude Tag**

**Full access**, a value of **How should Claude work in channels with guests**, makes Claude skip the guest check in every Slack channel the scope covers. Setting it on a channel's page therefore usually stops a recurring "Couldn't check this channel just now" message, which can arise when the membership check fails on an unusually large channel. Only an organization Owner can choose this value, and what it exposes in a channel with guests should be weighed before it is turned on.